`compact_20260112` names the edit that turns on threshold compaction, a beta Claude Messages API feature that summarizes older context once input reaches a token count. The edit goes in `context_management.edits`, and the request carries the beta header `compact-2026-01-12`. Its `type` is a required string and has to read `"compact_20260112"`. The other three parameters can be left out: `trigger` is an object, `pause_after_compaction` is a boolean that starts as `false`, and `instructions` is a string that starts as `null`.

```json
{
  "type": "compact_20260112",
  "trigger": {"type": "input_tokens", "value": 150000},
  "pause_after_compaction": false
}
```